One folder per skill, holding both the skill and a README about it, is the layout that the Anthropic DevRel team uses for the reusable skills it shares outside the official plugin marketplace. The skill portion consists of `SKILL.md` together with whatever supporting files it has, while the README follows `_template/README.md` as its starting point. This arrangement applies to the `skills/` directory of the GitHub repository anthropics/claude-code-playground.